**Q: Our app is Next.js with Prisma and Stripe. Am I right that the Claude Code automation recommender uses the stack itself to decide what to suggest?**

Yes. The claude-automation-recommender skill in Anthropic's claude-code-setup plugin maps stack indicators to recommendations. The language or framework, read from package.json, pyproject.toml or import patterns, informs hooks and MCP servers (external tool integrations). A frontend stack of React, Vue, Angular or Next.js informs Playwright MCP and frontend skills. A backend stack of Express, FastAPI or Django informs API documentation tools. Databases, meaning Prisma, Supabase, Convex or raw SQL, inform database or backend MCP servers. External APIs such as Stripe, OpenAI or AWS SDKs inform context7 MCP for docs. For Next.js, Prisma and Stripe, the matching rows are the frontend, database and external API ones.